**Credential precedence in Claude Tag**

Credential precedence decides which sign-in Claude Tag, the Claude participant in Slack, uses when two credentials exist for the same host. The narrowest scope supplies the credential: a channel's credential beats the workspace's, and the workspace's beats the one on the organization-wide Slack page. There is no fallback. If the winning credential returns a 401 or 403, Claude Tag does not quietly retry with the next credential in line.